**Design note: scripting around Claude Code**

*Context.* Our automation updates Claude Code, runs it non-interactively with `-p`, and posts messages to a running session through the cross-session messaging inbox socket. Three changes from the August 25, 2026 releases shape the design.

*Decision 1: connect to the socket late.* Claude Code 2.1.243 changed the inbox socket to close any connection that sends no complete line within 30 seconds. A script that opens the connection first and then spends a minute building its payload would be disconnected. Our scripts therefore prepare the data, connect once it is ready, and send a complete line promptly.

*Decision 2: treat updates as free of the consent prompt.* The maintenance job runs this command:

```
claude update
```

Claude Code 2.1.246 changed both `claude update` and `claude install` so that a pending managed-settings consent prompt no longer appeared mid-command. The prompt was postponed, not removed. It waits for the next interactive session, so a person still has to answer it there.

*Decision 3: let Claude Code recover interrupted responses.* Version 2.1.246 also improved non-interactive sessions, meaning `-p` runs, SDK sessions and cloud sessions. When a server error, connection loss or stall cut a response off mid-stream, the session began to continue the response automatically where it had previously ended with an error. Our wrapper requires 2.1.246 or later to rely on this, and it checks `claude --version` before starting a run.